**Q: If I give Claude Code a simple CSV-to-JSON script task at low, default and max effort, I assume low just fails and only max gets it right?**

That isn't the expected result for a task this small. With the same prompt on the same model, in three fresh sessions, all three folders should end up holding a working converter. What should change is the spend: the token totals shown by `/usage` should climb from low to default to max.

Effort sets how hard the model works, not how much it knows. Low effort becomes a problem when the task is more complex than the level allows, in which case the model will likely stop early and return unfinished work.